Hana manages a help center and worries that an automated grader will wave through any answer that sounds confident. The recorded evaluation in the Claude Cookbook guide "Retrieval augmented generation" (July 2, 2024) shows where a Claude judge drew the line. Claude 3.5 Sonnet compared answers from Claude 3 Haiku with reference answers and returned `false` in two situations.

The first was a direct contradiction. Asked where to view rate limits, the generated answer named the "Plans and Billing section", while the reference named the "Rate Limits tab", so the judge failed it. The second was a missing critical piece: an answer about chain-of-thought prompting covered latency but never mentioned whether the task needs in-depth thinking. For her own system, Hana should write reference answers that state the essential points precisely, since those are what the judge compares against.